`RunToCompletion()`, `All()` and `NextMessage()` are three ways to drive the beta tool runner in the Claude API Go SDK, the helper that automates the tool use loop. `RunToCompletion()` serves simple one-shot usage and runs until Claude produces a final response. `All()` is an iterator for processing each message in the conversation. `NextMessage()` advances the runner step by step.

```go
message, err := runner.RunToCompletion(context.Background())
```